**I merge the primary stream and a subagent's stream into one log and dedupe on event `id`. My tool confirmations still show up twice. Why?**

Because `id` isn't a reliable shared key for those events. In a Claude Managed Agents (beta) multiagent session, a `user.tool_confirmation` or `user.custom_tool_result` that you post can appear both on the primary thread (the session-level stream) and on the subagent's own thread, and the two copies can have different `id` values. Match them on other fields. For a confirmation, compare `type` and `tool_use_id`. For a custom tool result, compare `type` and `custom_tool_use_id`. Two events that agree on that pair are copies of the same response, even when their `id` values differ.